# Design Note: Why MCP Needed a Skills Convention

**Subject:** the motivation behind the Model Context Protocol (MCP) Skills Extension, SEP-2640, created 2026-04-23.

**Background.** An Agent Skill is a directory containing at least a `SKILL.md` file, and it supplies an agent with structured workflow instructions. Native skills support in host applications showed strong demand for this kind of content. When the proposal was written, MCP offered no conventional way to ship it next to the tools it describes, and three problems followed.

**Problem 1: fragmented distribution.** A server and the skill that teaches an agent to use it lived apart. Each was versioned, discovered and installed on its own. Someone who installed a server from a registry saw nothing to indicate that a companion skill existed.

**Problem 2: limits on instruction size.** A server can already send guidance to a client. As the proposal describes it, these server instructions arrive in the `instructions` field of the `server/discover` result, and their size is bounded in practice. Complex workflows do not fit that model. The example cited is the mcpGraph skill, which runs to 875 lines.

**Problem 3: inconsistent ad-hoc solutions.** With no shared rule, several independent implementations each devised a `skill://` URI structure of their own. They disagreed on what the authority and the path meant and on how sub-resources were addressed.

**Approach taken.** SEP-2640 responds with a single convention for serving Agent Skills over MCP, built on the existing Resources primitive. The server that provides the tools can also provide the skill, the workflow text travels as resources outside the `instructions` field, and implementations share one addressing convention in place of several competing ones.